A school administrator who has never used a chat-based assistant with other software wonders whether she must learn special commands to reach her Webex calendar and messages from Claude. The Webex for Claude listing, which presents the Webex Suite MCP in the Claude marketplace, shows requests written as ordinary sentences. Its example prompts include "What meetings do I have this week?" and "Summarise my last team meeting." for meetings, "Find all my unread messages for today" for messaging, and "Find Vidcast videos about the new product onboarding." for Vidcast videos. None of these examples contains a tool name or any syntax. She can phrase a question about her week's meetings the way she would put it to a colleague.